503 is the status a Claude Compliance API local session endpoint returns when it can't read a session's tags, the user-set labels such as cost codes. These endpoints serve Claude Enterprise organizations and cover sessions on users' machines. The failure isn't confined to the affected session: a read problem with one session's tags makes the whole request return the error. Retry the request with backoff.